Developers who want example code for the Zoom Video SDK for Linux can choose by goal among three repositories named in the Zoom plugin's video-sdk/linux skill (partner-built, in `anthropics/knowledge-work-plugins`). For a GTK3 user interface, the sample is `tanchunsiong/videosdk-linux-gtk-quickstart`. For a Qt6 user interface, it is `tanchunsiong/videosdk-linux-qt-quickstart`. Working with raw data points to the official sample, `zoom/videosdk-linux-raw-recording-sample`, found at https://github.com/zoom/videosdk-linux-raw-recording-sample.